Andrei wrote a custom command for Claude Code that contains a shell line starting with an exclamation mark, and the line uses the command's arguments. His build script pipes several words of arguments into it. After an update, that line is handled differently, and he wants to know why.

Claude Code 2.1.348 changed this for `claude -p` and piped runs. In skills and commands, `!` shell lines that use piped arguments are now left for Claude to run, when the arguments go beyond one plain word. Andrei's script pipes in several words, so his `!` line falls under the change.

The changelog's advice is to "pass arguments you trust in the prompt instead". Andrei trusts the values his script produces, so he moves them out of the pipe and into the prompt.